Pulling the text of only pages 1-5 out of a PDF from the shell takes the flags `-f 1 -l 5`, and keeping the layout takes `-layout`. The simplest form names just the input PDF and the output text file. These options belong to pdftotext, part of poppler-utils and one of the command-line tools in the `pdf` skill of the research-agent demo in anthropics/claude-agent-sdk-demos.

```bash
pdftotext -f 1 -l 5 input.pdf output.txt  # Pages 1-5
pdftotext -layout input.pdf output.txt
pdftotext input.pdf output.txt
```